**Who was Anthropic looking for to try Claude in Chrome early on? I'd have guessed people with high-stakes, sensitive setups, since that would stress-test it hardest.**

It was the reverse. For the August 2025 pilot of Claude in Chrome, Anthropic said it wanted trusted testers who didn't have setups that were safety-critical or otherwise sensitive. The other condition was that testers be comfortable with Claude taking actions in Chrome on their behalf, which is what the extension does when a user instructs it.

In the same announcement Anthropic acknowledged that some vulnerabilities remained to be fixed before it could make the product generally available. A later update to the announcement says Claude in Chrome is now generally available.